**I remember Legora's CFO saying Salesforce in Claude cut meeting briefing time from hours to seconds. Did he really say that?**

Yes. David Eckstein, Chief Financial Officer of Legora, described the effect of the plugin on his company's sales team this way: "With Salesforce in Claude, our sellers turn live data into meeting briefings in seconds instead of hours. As our sales team grows, every new rep starts with a full picture of the law firms we serve." This is Eckstein's own account of Legora's experience. Legora is one of the Anthropic customers, along with GitLab and Siemens, that Anthropic said had deployed Salesforce in Claude to their organizations.